**Q: What is Optiver's Tech 2030, and where does Claude fit?**

Tech 2030 is an internal strategy at the trading firm Optiver, led by CTO Lance Braunstein. Anthropic's case study on Optiver lists its aims: to give the firm reusable platforms and faster research, to bring agentic workflows into engineering, research and core operations, and to let engineers turn their ideas into live impact in the markets. Claude is one of the technologies helping Optiver work toward that goal.